# Code review: plugin MCP server policy for Claude Desktop

An administrator proposed two changes to Claude Desktop's managed configuration for a fleet in which some devices are older than v2.110.0. The first is this JSON:

```json
{
  "mcp": {
    "allowedPluginServers": [
      { "serverUrl": "https://mcp.example.com" }
    ]
  }
}
```

The second makes this the only entry in `managedMcpServers` (its `toolPolicy` is omitted here) and removes the matching permissions from `orgPluginSettings`:

```json
{ "name": "tickets", "transport": "policy-only" }
```

**The allow list has the right shape.** `mcp.allowedPluginServers` is the JSON form of the MDM key `allowedPluginMcpServers`, an array of objects that lists allowed plugin MCP servers by `serverUrl`. It first shipped in v2.2553.0 (2026-09-17), alongside the Windows helper script key `inferenceCredentialHelperWindows`.

**The entry suits updated devices.** Release v2.110.0 (2026-09-15) introduced `policy-only`. Such an entry sets `toolPolicy` for an MCP server that an installed plugin provides, and the app neither connects to nor launches anything for it. Matching is by `name`. In Chat, Cowork and Code the entry overrides `orgPluginSettings` for that server.

**Restore the `orgPluginSettings` permissions.** Earlier releases drop a `policy-only` entry, report it under Configuration parse errors in the diagnostic report, and apply `orgPluginSettings` to the server instead. The same permissions belong there while those releases are in use.

**Blocking: the list contains only `policy-only` entries.** Releases before v2.110.0 cannot read such a list at all. Until they update, they keep user-added MCP servers and servers from a project's `.mcp.json` out of Code sessions. This list has to wait until every device has updated.